**The single Enterprise seat for Chat and Chat + Claude Code organizations**

The single Enterprise seat is the unified seat type of Claude Enterprise plans, and it includes Claude Code, Cowork, Chat and more. Organizations on the legacy Chat and Chat + Claude Code seat types switch to it at their next renewal, upon signing a new contract. HIPAA-ready organizations are an exception: they are provisioned with separate Chat and Chat + Claude Code seat types and are not eligible for the unified seat. Questions about an upcoming renewal go to the organization's Anthropic Contact or Anthropic's Sales team.